**An agent with no IAM role on Amazon Bedrock**

No request can create an agent without an IAM role in Claude Managed Agents on Amazon Bedrock (beta). Create Agent (`POST /anthropic/v1/agents`) answers with a 400 error if the request names no role or an empty one. An agent that was nonetheless stored with no role is the single case in which the returned agent object shows null for its role field, `execution_identity`.